Marisol runs a bakery with two locations and has about ten minutes on a Monday to work out whether her sales efforts are paying off. A thick pile of charts would go unread, and she wants to know what she would get if she asked Claude for a growth report.

The growth-pulse skill in Anthropic's Small Business plugin, published in the GitHub repository anthropics/knowledge-work-plugins, has an output template built for this. It limits the report, called a pulse, to one page in a fixed order: "The story first, the numbers underneath, three actions at the end." Marisol would first read what the period means for her business, then see the figures behind that reading, such as revenue, leads and win rate, and finish with the actions to take.